# Choosing a Claude Code hook for the moment work stops

Several Claude Code hook events fire around the end of a turn. A hook is a handler you configure to run automatically on an event, and a matcher narrows which occurrences trigger it. The right event depends on how the work ended and whether you need to influence what happens next.

**The API returned an error and you want an alert.** Pick `StopFailure`. It takes the place of `Stop` whenever an API error ends the turn, and it fits logging, alerting, and recovery actions. It can't decide anything: its exit code and output are ignored, except for `terminalSequence`.

**Someone or something cut the turn short and you want a record or a cleanup.** Pick `Interrupt`, available from Claude Code v2.1.335. It covers interrupts that end Claude's turn in the main conversation, with `Esc` as the familiar case. As with `StopFailure`, Claude Code pays attention only to `terminalSequence` and ignores the rest of the output and the exit code. The input adds `source`, `reason`, and optionally `via` to the common fields. A `matcher` set to a `source` value filters the event, and leaving it out runs the hook for every source.

**A teammate in an agent team is wrapping up and you want a quality gate.** Pick `TeammateIdle`. It fires when the teammate has finished its turn and is about to go idle, which is the point to require passing lint checks or confirm that output files exist. Matchers aren't supported, so it fires on every occurrence.

**Claude finished responding normally.** Pick `Stop`, which runs after neither an interrupt nor an API error.